**My understanding is that /draft-response writes more formally to recent sign-ups and loosens up after about three months. Right?**

Yes. In Anthropic's customer-support plugin, the `/draft-response` skill adjusts tone by relationship stage and draws the line at three months. A new customer (0-3 months) gets a more formal, professional reply with extra context and explanation, because the skill says not to assume knowledge. It also calls for proactively offering help and resources. An established customer (3+ months) is addressed in a warm, collaborative way, with more direct and efficient communication. Drafts for established customers can reference shared history and previous conversations, and they should show awareness of the customer's goals and priorities.